**What you send and what comes back when creating a dream**

Creating a dream in Claude Managed Agents involves a request and a returned resource that look alike but differ in several places. A dream, in research preview on the Claude API, is an asynchronous job that turns a memory store and past session transcripts into a new, reorganized store.

| Item | In the request | In the `dream` resource at creation |
| --- | --- | --- |
| `model` | A plain string, `"claude-opus-5-6"` | An object, `{"id": "claude-opus-5-6"}` |
| `inputs` | Store and sessions | Echoed back |
| `instructions` | Optional string | Echoed back |
| `id` | Not sent | Begins with `drm_` |
| `status` | Not sent | `"pending"` |
| `outputs` | Not sent | `[]` |
| `session_id`, `ended_at`, `archived_at`, `error` | Not sent | `null` |
| `usage` | Not sent | Four counters, each 0 |

The response has `type: "dream"` and describes a queued job, so it contains no finished store. The counters in `usage` are `input_tokens`, `output_tokens`, `cache_read_input_tokens` and `cache_creation_input_tokens`.

Two request fields influence how the work is done. The `model` runs the dreaming pipeline, and only certain models qualify. The Opus choices are claude-opus-5-6, claude-opus-5-5, claude-opus-5, claude-opus-4-8 and claude-opus-4-7. Sonnet offers claude-sonnet-5-6, claude-sonnet-5-5, claude-sonnet-5 and claude-sonnet-4-6. Fable has claude-fable-5-2, claude-fable-5-1 and claude-fable-5, and claude-haiku-5-5 is the Haiku option.

The `instructions` text (`Instructions` in C# and Go) steers what gets synthesized and stays in force across the whole pipeline. It affects which material receives a close reading, which entries are merged or dropped, and what structure the output store takes.